**Is `804820989669` really Anthropic? It appears in CloudTrail for the roles tied to our S3 bucket.**

Yes, `804820989669` is the Anthropic AWS account that the Claude Console's setup files name for Amazon S3 storage under Enterprise Frontier Safeguards (EFS), a beta feature of Claude Platform. The rule to apply is that every `AssumeRole` call into the IAM roles created by your setup should come from the Anthropic account named in your own setup file, so compare against that file. You'll find these calls in AWS CloudTrail **Event history** in `us-east-2`, whatever region holds the bucket. Don't confuse this number with `915198916910`, the account ID that CloudTrail shows for Anthropic's calls to a customer-managed key. If a different caller appears, contact your Anthropic account team.